**Unit-testing my computer use result builder: which keys are always there?**

I have fixtures for a successful action, a failed one, and a skipped one with `computer_toolset_20260801` on the Claude API.

**Answer:** Assert three keys on all three fixtures: `"type": "tool_result"`, the `tool_use_id` matching the call's `id`, and `"toolset_name": "computer"`. The outcome of the action doesn't change them, so build them first, as in this Python, where `block` is Claude's `tool_use` block:

```python
result: ToolResultBlockParam = {
    "type": "tool_result",
    "tool_use_id": block.id,
    "toolset_name": "computer",
}
```

The fixtures differ only in what comes next. Success adds the handler's output as `content`. A failure adds a short error message and `is_error: true`. A skipped action adds the halt text as `content`, also with `is_error: true`.